**Three ways a one-letter reply can trip up Python code**

The letter may not be at the expected index, because `claude-opus-5-6` can put a `thinking` block first or omit it. Whitespace may surround it. It may also be missing or be something else entirely. Two statements on the Claude Messages API response `message` cover all three cases:

```python
answer = next((block.text.strip() for block in message.content if block.type == "text"), None)
if answer not in ("A", "B", "C"):
    raise ValueError(f"Unexpected answer: {answer}")
```

Selection goes by each block's `type`, trimming by `strip()`, and rejection by `ValueError`.